**Q: Per-participant listings in the NIH/FDA protocol template: where do they go, and what's needed?**

They belong in Section 9.4.8, Tabulation of Individual Participant Data. In the NIH/FDA clinical protocol template that ships with the clinical-trial-protocol skill in Anthropic's anthropics/healthcare GitHub repository, the whole instruction is one sentence: "State whether individual participant data will be listed by measure and time point." The protocol therefore needs a statement on whether those listings will be produced. Section 9.4.8 falls under 9.4, Statistical Analyses, between 9.4.7 on sub-group analyses and 9.4.9 on exploratory analyses.